**Threading and frame rate in the Zoom plugin's production checklist**

The production checklist in the Zoom plugin's Video SDK Windows guide includes two items about the user interface. The threading item says to marshal all UI updates to the main thread. The frame rate item says to throttle video at 30fps, with the stated aim of preventing the UI from locking.

```
[ ] Threading: Marshal all UI updates to main thread
[ ] Frame Rate: Throttle video at 30fps to prevent UI lock
```